**Retrospective: lessons from rounds 3 to 6**

Our team used `/claude-api hillclimb` to tune a Claude-powered assistant, changing one thing per round and scoring it on a fixed eval. Four mistakes cost us time.

*Round 3: a rejected tool config ran to completion.* The server refused the new tool configuration, and our runner recorded each failure as a zero across the full set. Anything validated server-side at create or call time, including model parameters and `effort`, should be probed with one case first to confirm it is accepted and, where the response shows it, echoed back. A validation error on that one case would have been cheap.

*Round 4: we nearly trusted a bad score.* The drop looked like a regression until we opened `errors.jsonl`, which logs retries, timeouts and served-model mismatches. Its profile was grossly unlike the baseline's. Such a round is not a comparable data point, so we voided it and ran it again.

*Round 5: the patch pointed at the wrong files.* We were iterating on a temporary copy, and `v5/change.patch` referenced `.claude/hillclimb/`. Nobody could apply its hunks to the repository. The fix is to diff the original file so the patch carries real source paths. The full viewer shows this patch in its diff drawer when a Summary variant row is clicked.

*Round 6: the prompt had grown soft.* We had skipped the de-fluff pass, and lines such as "be careful" had piled up, each reasonable when added. Platitudes, restatements of default behavior and non-operational advice now get cut before every change is applied.